Diego's AI application for property managers has a hard-coded list of the functions that a partner's server offers. Whenever the partner adds or changes one, he has to ship a new release.

The Model Context Protocol (MCP) replaces the fixed list with discovery. Each server primitive type (tools, resources and prompts) has a `*/list` method, and MCP clients use these methods to find out what is available. This design lets listings be dynamic, so the client learns the current set by asking.

For tools, which are functions an AI application can invoke, Diego's MCP client follows three steps:

1. It calls `tools/list` to get the available tools.
2. It provides those tools to the model.
3. It executes the ones that the model calls, using `tools/call`.

Resources and prompts are listed the same way, then retrieved with `resources/read` and `prompts/get`.